**Finding out that the list of readable MCP resources is different**

When the set of resources a client can read from changes, a Model Context Protocol (MCP) server has an optional way to say so. In version 2026-07-28 of the specification, that signal reaches only clients that included the `resourcesListChanged` filter field when requesting notifications, and it is carried on their `subscriptions/listen` stream. A client that skipped the filter field does not get it. The server-to-client notification is called `notifications/resources/list_changed`, typed in the schema as `ResourceListChangedNotification`.